**Quitting and blank lines in the C# MCP chatbot**

Typing `exit`, `EXIT` or `Exit` ends a session in the C# Model Context Protocol (MCP) example client, because the word is matched with `StringComparison.OrdinalIgnoreCase`. Pressing Enter on a blank line, or on one with only spaces, sends nothing to Claude: `string.IsNullOrWhiteSpace` catches it and the user is prompted again. Both checks belong to a `while` loop that reads its queries with `Console.ReadLine()`.

```csharp
while(Console.ReadLine() is string query && !"exit".Equals(query, StringComparison.OrdinalIgnoreCase))
{
    if (string.IsNullOrWhiteSpace(query))
    {
        PromptForInput(); // prints the input prompt again
        continue;
    }
    // other input is sent to Claude here
}
```